A buyer may pick a rival because it has a dealbreaker capability, or because it connects to tools the buyer already runs. The buyer may prefer another pricing model, keep the current vendor since switching costs too much, respond to a better demo or quicker replies or more relevant case studies, or go with the safer, more familiar name. These six explanations are labeled feature gap, integration advantage, pricing structure, incumbent advantage, sales execution and brand/trust by the competitive-brief skill in Anthropic's product-management plugin, which lists them as common win/loss patterns.